Claude Platform on AWS serves the beta Update Compliance Settings endpoint at `https://aws-external-anthropic.$AWS_REGION.api.aws/v1/organizations/compliance_settings`. Requests are signed with SigV4 using curl's `--aws-sigv4` option and AWS credentials, and the example includes the `x-amz-security-token` and `anthropic-workspace-id` headers. This command enables the Compliance API:

```bash
curl https://aws-external-anthropic.$AWS_REGION.api.aws/v1/organizations/compliance_settings \
    -H 'Content-Type: application/json' \
    -H 'anthropic-version: 2026-10-21' \
    --aws-sigv4 "aws:amz:$AWS_REGION:aws-external-anthropic" \
    --user "$AWS_ACCESS_KEY_ID:$AWS_SECRET_ACCESS_KEY" \
    -H "x-amz-security-token: $AWS_SESSION_TOKEN" \
    -H "anthropic-workspace-id: $ANTHROPIC_AWS_WORKSPACE_ID" \
    -d '{
          "state": {
            "type": "enabled"
          }
        }'
```